A help-desk assistant for an internet provider receives outage alerts at arbitrary moments. The developer wants to pass each alert to Claude as an operator fact and needs to know where in the history it is allowed to go.

The Claude Messages API accepts it as a mid-conversation system message, with a placement rule whenever the message carries content (`text`, `tool_addition`, or `tool_removal` blocks). Directly before it must come a `user` turn, including one holding `tool_result` blocks, or an `assistant` turn that ends in a server tool result. After it comes either nothing or an `assistant` turn. The app therefore holds each alert until a valid slot exists:

```json
[
  { "role": "user", "content": "My connection keeps dropping." },
  { "role": "system", "content": "An outage is confirmed in the customer's area." },
  { "role": "assistant", "content": "There is an outage near you right now." }
]
```